Before adding any new tool for his team, the office manager at a small architecture practice asks one thing: has anyone confirmed who built it? A junior colleague has suggested a file converter from the Claude marketplace, and he wants an answer before agreeing.

The plugin is Convertfile, and its marketplace listing has a field called "Developer tier". For Convertfile that field reads "Verified". The listing defines the label this way: "Verified plugins come from developers whose identity Anthropic has verified." So the check was made by Anthropic, and its subject is the identity of the developer, who appears on the listing as "system operator".

He can confirm this himself by opening https://claude.com/marketplace/plugins/convertfile and reading the tier beside the maker's name. A "Learn more" link accompanies the definition.